`context_management` is the Python SDK argument that holds the compaction trigger. Its `edits` list takes a `compact_20260112` entry, and that entry's `trigger` gives the input token count at which the Claude Messages API summarizes older context. Threshold compaction is in beta, so the call goes through `client.beta.messages.create` with `compact-2026-01-12` in `betas`. The value shown equals the default, and any replacement must be 50,000 or more.

```python
client = anthropic.Anthropic()
messages = [{"role": "user", "content": "Draft a migration plan"}]
response = client.beta.messages.create(
    betas=["compact-2026-01-12"],
    model="claude-opus-5-6",
    max_tokens=16000,
    messages=messages,
    context_management={
        "edits": [
            {
                "type": "compact_20260112",
                "trigger": {"type": "input_tokens", "value": 150000},
            }
        ]
    },
)
```